When a series of readings lacks one entry, the graph shows a gap at that point, and every number that the user did provide stays unaltered. A line graph of temperatures with one reading missing would therefore have a gap where that reading belongs. This is the behavior that Pagespool's listing in the Claude marketplace claims for its graphing plugin, Graph Maker.